Loading the Zoom Meeting SDK for Web from its CDN takes six script tags in a fixed order. From `https://source.zoom.us/{VERSION}/lib/vendor/` a page loads `react.min.js`, then `react-dom.min.js`, `redux.min.js`, `redux-thunk.min.js` and `lodash.min.js`. Only after those comes the SDK file, `https://source.zoom.us/zoom-meeting-{VERSION}.min.js`, where `{VERSION}` stands for the SDK version. The troubleshooting guide shipped with the partner-built Zoom plugin in anthropics/knowledge-work-plugins says the order must be exact. When the scripts are out of order, the SDK does not load and the page reports `ZoomMtg is not defined`.